**Skills missing just after a connector update**

A developer who updates an MCP connector and sees no skills in Claude may be looking too soon. If the update altered the list of skills, chats in Claude can need hours to reflect it. The wait can reach a day when the connector has only just switched to the protocol revision that Skills over MCP requires, which is MCP revision 2026-07-28.